**Reviewing a one-line pull request**

*A junior dev sent me this as the whole migration off the legacy code execution tool. Can I approve it?*

```diff
- "type": "code_execution_20250522"
+ "type": "code_execution_20250825"
```

That diff is the correct upgrade for the request. Whether it is the whole job depends on what happens to the response. If your application parses Claude API responses programmatically, ask for a review of that handling first, because the result block types change. The API stops sending `code_execution_result` blocks for Python runs and sends `bash_code_execution_result` and `text_editor_code_execution_*_result` blocks instead. Existing Python code execution continues to work as before, and `code_execution_20250825` requires no beta header.